# Thinking blocks and the messages cache

Thinking blocks, the content that Claude models return when thinking is enabled, are part of the conversation history on the Claude API. They therefore affect the messages tier of the prompt cache, which sits after the tools and system tiers. Three separate mechanisms are worth telling apart.

**Stripping depends on the model.** Consider a regular user message, meaning one that is not a tool result, sent with thinking enabled. Claude Fable 5, Fable 5.1, Fable 5.2, Mythos 5, Mythos 5.1, Mythos 5.2, Mythos Preview, Opus 4.5 and later (Opus 5.6 included), Sonnet 4.6 and later, and Haiku 5.5 keep previous-turn thinking blocks by default, so the messages cache remains valid. Earlier Opus and Sonnet models, and Haiku models through Haiku 4.5, remove the previously cached thinking blocks from context on that same request. Everything after the first removed block leaves the cache. Agent loops reveal this as a jump in `cache_creation_input_tokens` whenever a plain user message comes after tool use.

**Dropping depends on the block.** The API may drop a thinking block on a given request, for instance when the receiving model cannot read it or a history-editing check yields `drop_block`. The tools and system caches are unaffected, while the messages cache changes starting at that block. There is no cache-preserving alternative. Readable blocks passed back unchanged do no harm.

**Reconfiguring affects every model.** Turning thinking on or off between requests invalidates the messages cache on all models, including those that preserve thinking blocks. A change to the top-level `output_config.effort` behaves just like a change to thinking parameters. On models that render the thinking configuration ahead of tools and system, those two caches are invalidated as well.